`Got:` and `Needed one of:` are the two labels in the scope error of the Claude Compliance API. A key that lacks the scope an endpoint needs receives HTTP 403 with `error.type` set to `permission_error`. The list after `Got:` is what the key carries, and the list after `Needed one of:` is what the endpoint accepts.

```json
{
  "error": {
    "type": "permission_error",
    "message": "Missing required scopes. Got: ['read:compliance_activities'] Needed one of: ['read:compliance_user_data', 'read:org_audit']"
  }
}
```

Delete endpoints are the exception: their second label is `Needed: [...]`.